Flagging a risk early leaves a team with more options, and for that reason the At Risk status is meant to be used proactively. A project earns it when work has slipped behind the planned pace or a risk has become real, when mitigation has started without a certain result, and when commitments could be missed unless someone intervenes or scope is adjusted. In the Green/Yellow/Red status framework from the stakeholder-update skill of Anthropic's product-management plugin, this status is Yellow.